An `anthropic_telemetry_destination`, managed by the Anthropic Terraform provider, has a workspace list that Terraform sees only in part on Claude Platform on AWS: just the workspaces of the user's own account and Region are visible. An apply that replaces the destination, or that switches the `workspaces` argument between `all`, `include` and `exclude`, can remove the other workspaces from the list. The plan does not show that removal.